**Q: I'm storing Message Batch IDs in a database. I saw one that looks like `msgbatch_013Zva2CMHLNnXjNJJKqJ2EF`, so can I validate them with a regex and a fixed-width column?**

Avoid both. The `id` field of the object that the Message Batches API returns from `POST /v1/messages/batches` is a string that uniquely identifies the batch, but the format and length of these IDs may change over time. A pattern check or a column sized to today's example could therefore reject or truncate a valid ID later. Save the value exactly as it arrives and treat it as an opaque string. It is different from `custom_id`, which you choose for each request inside the batch and which does follow a fixed pattern: `^[a-zA-Z0-9_-]{1,64}$`.